**Q: I added `anthropic/maxResultSizeChars` to my MCP tool. I assume I still have to tell Claude Code users to bump `MAX_MCP_OUTPUT_TOKENS`, or the token cap cuts in first?**

Not for text. `MAX_MCP_OUTPUT_TOKENS` is the environment variable that sets the maximum MCP output in tokens (25,000 by default), but for text content a tool's `anthropic/maxResultSizeChars` annotation works independently of it. Claude Code uses the character value declared in the tool's `_meta`, so your users can leave the variable alone.

Images are the exception. A tool that returns image data remains bound by the `MAX_MCP_OUTPUT_TOKENS` limit even when it declares the annotation. If such a tool hits the limit, users raise it before starting Claude Code:

```bash
export MAX_MCP_OUTPUT_TOKENS=50000
claude
```